**Why do some subagents vanish from my Claude Code panel, and why doesn't a plain click open links in fullscreen anymore?**

Both behaviors come from Claude Code 2.1.181. In the subagent panel, idle subagents hide automatically after 30 seconds, and the list is capped at 5 rows with scroll hints for the rest. Keyboard hints for the panel now show in the footer.

As for links, that release changed fullscreen mode so that opening a URL requires Cmd+click on macOS or Ctrl+click. The modifier requirement matches native terminal behavior.